Self-hosted Claude Managed Agents inherits the security model of self-hosted sandboxes, changed in two places. First, duties that the model gives to Anthropic become yours, among them securing the server, hosting memory stores, and detecting unusual usage. Second, the model's suggestion of a separate workspace and environment for each trust boundary is replaced: every trust level requires a deployment of its own. A deployment is one or more servers, their database, and your sandboxes.